**Two ways Claude Code's sec-default mod treats version control events**

sec-default ships inside Claude Code and limits the `user` tier, where a person's installed plugins run. For version control it uses two patterns.

| | Ask past the user tier first | Continue past the user tier |
| --- | --- | --- |
| Events | `vcs.detect`, `vcs.diff` | `vcs.isolate`, `vcs.list`, `vcs.status`, `vcs.release` |
| Condition | None | Managed settings hold a `WorktreeCreate` or `WorktreeRemove` hook, or no policy can be read |
| A person's plugin | Gets only what nobody else answered | Cannot make, list, read or remove a working copy in place of the organization's hooks |

Under the first pattern, an answer from the organization's tiers, the built-ins or the engine stands. For `vcs.diff` that includes their own `unknown`. A person's plugin therefore cannot drop the Git status block, and a system beside or inside Git needs an organization's plugin. One effect remains open to a person's plugin: claiming the folder a session starts in drops the shell tools' commit and pull-request steps for the whole session, even after a later `cd` into Git. Git's safety cautions stay in every folder.

When the second pattern's condition is not met, its four events pass. The exception is a `vcs.status` with no `name` about a system other than Git, which asks past the user tier first, as `vcs.diff` does.

Treating an unreadable policy as one in force is not limited to version control. At `env.set`, having no policy to read makes every environment variable count as pinned against `user`-tier plugins. Pinned variables are not unpinned by the `allowModsToOverrideDenyRules` option.